**Q: We log full Messages API requests and our conversations with Claude run long. For `` `tool_result` blocks must come before other content ``, which messages actually need inspecting?**

With async tools, find the late result first. That is the `tool_result` sent after its call was initially answered with `status: "running"`. Then inspect two spots:

1. **The `user` message containing the late result.** If text or an image comes ahead of it there, move the message's `tool_result` blocks in front of that content.
2. **Any `user` message directly before it.** The API merges consecutive `user` messages, so that content counts too. Move it after the results or drop it.

Where the content turns up tells you which fix applies.